A Ruby app for podcast show notes is upgraded to v2 of the Ruby SDK, which uses Claude API version `2026-10-21`. Nothing raises, yet the developer notices in a request log that the call listing Claude models has stopped carrying its `anthropic-beta` header.

`client.models.retrieve` and `client.models.list` no longer take `betas:`. Passing the keyword raises no error, but it no longer sets the header, so leftover calls have to be found by searching the code. `Anthropic::ModelRetrieveParams` and `Anthropic::ModelListParams` have also lost their `betas` field. The same methods on `client.beta.models` send the beta headers:

```ruby
# Before
page = client.models.list(betas: [beta])

# After
page = client.beta.models.list(betas: [beta])
```

The beta methods return `Anthropic::Beta::BetaModelInfo`, where the non-beta ones return `Anthropic::ModelInfo`.